A freelance developer notices that the caption box he built for a client's webinar page keeps stacking up unfinished versions of the same sentence. He had appended every message that arrived. In the Zoom Video SDK for Web, each `caption-message` payload carries a boolean named `done`, and it separates two kinds of result. When `done` is true the transcription is final and should be displayed permanently. When it is false the text is an interim result, meant to be updated in place.

The Zoom plugin for Claude illustrates the branch with two display functions that the app supplies:

```javascript
client.on('caption-message', (payload) => {
  const { text, displayName, done } = payload;
  if (done) {
    addFinalTranscription(displayName, text);
  } else {
    updateInterimTranscription(displayName, text);
  }
});
```

He keeps only final lines in the log and overwrites the interim one.